**Must tools return JSON for Claude's code to work with them?**

*Asked by a newcomer:* Every example I've seen parses JSON. My tool hands back raw log text. Do I need to restructure it first?

*Answer:* Plain text works as is. Programmatic tool calling on the Claude API, which requires the code execution tool at `code_execution_20260120` or later, has a data filtering pattern that operates on the string directly:

```python
server_id = "srv-01"
log_text = await fetch_logs({"server_id": server_id})
errors = [line for line in log_text.splitlines() if "ERROR" in line]
print(f"Found {len(errors)} errors")
for error in errors[-10:]:  # Only return last 10 errors
    print(error)
```

This Python code splits the text with `splitlines()` and keeps lines containing "ERROR". It prints just the count and the last 10 matches.